A production planner sees a second company named as a possible source for a troubled gear and pencils in its deliveries for next month. The supplier quality engineer tells him to erase that date.

According to the supplier-quote-request skill of the Claude for Manufacturing plugin, an alternate supplier cannot simply start shipping. It has to be qualified through sample parts, first article inspection (a full dimensional report on the first production part), often a full PPAP (the production-part approval package) and sometimes a site audit. That takes weeks to months. The skill tells Claude to state the expected requalification path with the candidate list, so that nobody reads an alternate source as available next month. It gives this lead time as the whole argument for starting a sourcing action off the back of a quality finding: "the clock is long and it has just started."